# Three similar names compared: `anthropic-skills`, `claude-ai` and `claude-api`

Claude Code 2.1.282 touched three names that are easy to confuse. Two were namespaces that the release reserved. The third, `claude-api`, is a skill whose guidance was updated.

| Item using the name | `anthropic-skills` | `claude-ai` |
|---|---|---|
| Skill folders, command files, workflow commands | Stopped loading in 2.1.282 | Stopped loading in 2.1.282; load again in 2.1.283 |
| Plugin | Still loaded in 2.1.282, yielding name ties to synced skills | Same in 2.1.282; reservation reverted in 2.1.283 |
| Allow rule | `Skill(anthropic-skills:*)` limited in 2.1.282 to skills synced from claude.ai | `Skill(claude-ai:*)` limited likewise in 2.1.282; an ordinary prefix rule in 2.1.283 |
| MCP server | Listed no skills or prompts in 2.1.282 | Same in 2.1.282; skills and prompts load again in 2.1.283 |

Under the 2.1.282 rules, the limited allow rules did not cover plugins or other skills that merely used such a name. An affected MCP server's tools went on working, and giving the server a different name in the MCP configuration listed its skills and prompts again.

The `claude-api` skill received content updates in 2.1.282. On refusals, it now says that those occurring mid-stream bill at normal rates and that those occurring before any output count against rate limits, and it links pre-output refusal billing to the "How refusals are billed" docs. For Managed Agents, it recommends `ant apply` as the way to keep resources as version-controlled files.